**Why can't I `add` a user at the organization level?**

*`add` works for me on workspace members, so I figured the organization's user list had the same verb. My editor disagrees. Outdated package?*

An upgrade isn't the answer, because the two resources have different methods. In the Admin API, as spelled in Anthropic's Python SDK:

- `client.beta.organization.workspaces.members` has `add`, `list`, `update` and `remove`.
- `client.beta.organization.users`, the organization's members, has `list`, `update` and `remove`, with no `add` listed.
- `client.beta.organization.invites` is its own resource, with `create`, `list` and `delete`.

For someone who isn't in the organization yet, look at `invites` and its `create` method. Keep `add` for workspace membership. Note also that invites use `delete` where both kinds of membership use `remove`.